Visual feedback, where a model reviews a screenshot or render of an agent's output, can cover four checks listed in Anthropic's September 2025 Claude Agent SDK article. Layout concerns whether elements are positioned correctly and spacing is appropriate. Styling concerns whether colors, fonts and formatting appear as intended. Content hierarchy concerns whether information comes in the right order with proper emphasis. Responsiveness concerns whether the result looks broken or cramped, though Anthropic cautions that a single screenshot has limited viewport info.